Claude Managed Agents (beta) enforces a flow written as Agent (once) → Session (every run). The agent is the persistent config that carries `model`, `system`, and `tools`. You create it a single time and point to it by ID from then on. The session is the part that repeats, with a new one created for each run. Following this flow is mandatory, not a matter of style.